How would a team tell that a revised Claude prompt for classifying support tickets beats the old one? It needs a clear statement of what success means for that use case, plus some ways to check results against the statement empirically. Both should be in place ahead of any effort to improve the prompt. Teams that lack either one can find tips and guidance on Anthropic's page titled "Define success criteria and build evaluations".